**Q: I came across something called Botreeve while browsing Claude plugins. What is it, and how does it hook into Claude?**

Botreeve is a plugin listed in the Claude plugin marketplace, at claude.com/marketplace/plugins/botreeve. Its purpose is to bring botreeve into Claude, and the link between the two is the botreeve MCP connector. The listing opens its description with the words "botreeve in Claude" and names that connector as the route through which the plugin's features work. Those features center on botreeve groups: according to the listing, Claude can join such a group as a bot and take part in it, for example by posting and reading group messages.